Release notes for an open-source photo editor are drafted by Claude inside a GitHub Actions workflow. The maintainer is scripting the organization's setup and is unsure which address identifies GitHub as the signer of the workflow's tokens.

For Workload Identity Federation (WIF) on Claude Platform, GitHub Actions is registered as a federation issuer, the record of an OIDC identity provider. The issuer URL is `https://token.actions.githubusercontent.com`, and the signing keys are found through JWKS discovery. In the Python SDK, authenticated with an `org:admin` OAuth token:

```python
import anthropic

client = anthropic.Anthropic()

issuer = client.organization.federation.issuers.create(
    name="github-actions",
    issuer_url="https://token.actions.githubusercontent.com",
    jwks={"type": "discovery"},
)

print(issuer.id, issuer.name, issuer.issuer_url)
```

The returned object exposes `id` (starting with `fdis_`), `name` and `issuer_url`. The maintainer keeps the `id`, because a federation rule takes it as `issuer_id` when binding the issuer to a service account.